A monitoring chart for a network-troubleshooting assistant plots tokens per request. The developer knows that some requests to `claude-opus-5` were refused and answered by another model, yet those points look like single calls, with no trace of the first try.

The chart reads the wrong field for server-side fallback, the beta Claude API feature (header `server-side-fallback-2026-07-01`) that retries refused requests on another model. The top-level `usage` counts describe only the attempt that produced the returned message, and they never add tokens from different models. The per-attempt record is `usage.iterations`. This Python snippet reads it from the response JSON, parsed into a dictionary named `response`:

```python
for attempt in response["usage"]["iterations"]:
    print(attempt["model"], attempt["input_tokens"], attempt["output_tokens"])
```

A declined attempt lists its tokens whether or not it was billed, so these counts show token use, not the final charge.